Before each quarterly meeting, an executive assistant assembles papers for the company's directors, and every author hands in a differently shaped document. He would like a fixed outline that a decision paper always follows.

The chief of staff agent example in Anthropic's claude-cookbooks repository contains such an outline in its `strategic-brief` command, a prompt file that tells Claude how to write a brief on a given topic. It prescribes five sections under these headings:

```markdown
## Executive Summary
## Financial Analysis (via financial-analyst)
## Talent Perspective (via recruiter)
## Strategic Recommendation
## Alternative Options
```

The names in parentheses are the subagents, or specialist helper agents, that supply those two sections. The audience is set by the command's closing instruction: "Format for board-level presentation with clear sections and data-driven insights." That gives him both the order of the material and the standard of presentation for his directors.